`between_tools` and `computer_20251124` are the two identifiers to search for when Claude Sonnet 5.5 code moves to Claude Opus 5.6. The first is a thinking type, and you remove it from Messages API requests. The second is a computer use tool, which you replace with the computer use toolset on Amazon Bedrock. The Bedrock replacement also applies to code that comes from Claude Opus 5.5.